An estimator cannot weigh a past job as a guide to a new price without knowing how the two differ in things like quantity, finish or material inflation. So each prior job offered as a comparison comes with both the reason it matches and the ways it does not. Same-part-number history is searched before similar parts matched on material, process and size, and an empty search is reported plainly instead of being covered with a confident figure. Anthropic's Claude for Manufacturing plugin sets this approach for Claude in its quote-build skill.